Screenwriters use a Python brainstorming tool for hours at a stretch, and its maintainer wants the point at which old dialogue gets condensed to be written out in the code where teammates can see it. Threshold compaction, a beta feature of the Claude Messages API, summarizes older context when input tokens reach a trigger. In the Python SDK, the call goes through `client.beta.messages.create` with the `compact-2026-01-12` beta:

```python
client = anthropic.Anthropic()
messages = [{"role": "user", "content": "Help me outline a heist film"}]
response = client.beta.messages.create(
    betas=["compact-2026-01-12"],
    model="claude-opus-5-6",
    max_tokens=16000,
    messages=messages,
    context_management={
        "edits": [
            {
                "type": "compact_20260112",
                "trigger": {"type": "input_tokens", "value": 150000},
            }
        ]
    },
)
```

The value 150000 matches the default and can be changed to anything from 50,000 tokens up; `input_tokens` is the only trigger type. Because `max_tokens` also caps the summary and Claude Opus 5.6 writes long ones, keep it at 16,000 or more on that model.